A tool failed while Mateo, a logistics planner, was working with a connector in Claude for M365, signed in with his Claude account. He is curious what the add-in said about the failure and whether the report points to him.

With a Claude account sign-in, Claude for M365 sends error reports to Sentry, and each one carries the user's account ID. It also gives the type of error, where in the add-in's code it happened, the name of the tool that failed, and other details about the failure, such as IDs and counts.

The report describes the surroundings too. It lists the hosts the add-in contacted, which can include the host of Mateo's connector, and the add-in pages he visited before the error. The browser's user agent string goes in whole, naming the operating system and usually the browser and its version.